# The `/onboarding` Skill in Anthropic's HR Plugin

Anthropic's GitHub repository anthropics/knowledge-work-plugins contains a people operations plugin named `human-resources`. It is designed primarily for Cowork, Anthropic's agentic desktop application, and it also works in Claude Code. One of its skills, `onboarding`, generates an onboarding checklist and a first-week plan for a new hire.

The skill's description names the situations it is meant for. It applies when someone has a start date coming up, when the pre-start task list of accounts, equipment and buddy has to be built, when Day 1 and Week 1 need scheduling, and when a new team member needs 30/60/90-day goals, meaning goals set for the 30-, 60- and 90-day marks.

A user starts the skill with a slash command:

```
/onboarding $ARGUMENTS
```

The skill's front matter carries an argument hint that shows what belongs after the command:

```yaml
argument-hint: "<new hire name and role>"
```

Name and role are two of the five inputs that the skill asks the user for. The other three are the team that the person is joining, the start date and the manager.

All five inputs reappear at the top of the result, which is a Markdown plan that opens with this header:

```markdown
## Onboarding Plan: [Name] — [Role]
**Start Date:** [Date] | **Team:** [Team] | **Manager:** [Manager]
```

Eight sections follow the header. Six of them move forward in time: Pre-Start (Before Day 1), Day 1, Week 1, 30-Day Goals, 60-Day Goals and 90-Day Goals. The last two, Key Contacts and Tools Access Needed, are tables.